An engineering director is reviewing a migration plan and asks two things: whether agents that check other agents justify their cost, and who gets the final say on correctness. Anthropic's July 2026 best practices for code migrations with Claude Code answer both in one line: "Make review adversarial and verification mechanical." On the first question, Anthropic says adversarial review allows for longer-running tasks and is often worth the token consumption. In the translation step, this means two reviewers evaluate the implementers' work using separate contexts, and a disagreement between them goes to a third agent. On the second question, scripts should be the referee, and the examples Anthropic gives are a compiler, a diff and a test suite.